The shortcut `@daily` is not a supported way to express the schedule of a Claude Managed Agents deployment, and neither is any other predefined cron shortcut. Extended syntax is also outside what is accepted: no seconds field, no year field, and none of the characters `L`, `W`, `#` or `?`. These limits apply to the five-field POSIX value held in `schedule.cron.expression`, an attribute of the `anthropic_beta_deployment` data source in the Anthropic Terraform provider.